Spark, a plugin that connects Claude to a user's inbox, includes features listed as "Organize and manage." Claude can reclassify smart categories, and it can manage contacts. The contact actions are blocking or accepting a contact, setting a category, marking a contact important or primary, and toggling auto-summary. Contact management is part of write access and is available only where the user has enabled it.